**Worked example: a 250-wallet CSV uploaded to Tres Finance**

Suppose an accountant uses the tres-wallets-upload skill, part of the TRES Finance plugin for Claude Code, to onboard a CSV file of 250 on-chain wallets. The skill's instructions would have Claude handle the file as follows.

*The missing column.* The file's headers include a name and a network, but nothing that the skill recognises as `address` or its alias `identifier`. For a CSV with no `address` column, the instruction is to ask the user to map the column that holds the wallet address, so Claude asks and the accountant points to the third column.

*The repeated wallet.* Rows 14 and 90 turn out to be the same wallet. A duplicate within the batch causes Claude to mark both rows as errors. The accountant must remove or fix one of them, and chooses to delete row 90, which leaves 249 wallets.

*The batch size.* The skill normally runs an API check for wallets that already exist in Tres. That check is skipped for a batch of more than 200 wallets, and 249 is over the threshold, so Claude omits it and shows an informational note. A batch of 200 wallets or fewer would not qualify for the skip.

*The failed creation.* After the accountant confirms the preview, Claude sends the batch through the TRES MCP API, and the mutation returns errors for two wallets. The skill's rule for a mutation error is to show the error per wallet and offer a retry, so the accountant sees each of the two errors separately and can try again.